**What `thinking: {"type": "between_tools"}` accepts and returns on Claude Sonnet 5.5**

`between_tools` is the setting that runs Claude Sonnet 5.5 without up-front thinking, accepted at `high` effort or below. Its configuration takes one field:

```json
"thinking": {"type": "between_tools"}
```

Any additional `thinking` field (`Thinking` in C# and Go) causes a 400 error, and that includes `display` (Ruby: `display_`; C# and Go: `Display`). None is needed for progress updates. The longer notes the model writes between tool calls come back as `thinking` blocks with their summaries already filled in, so the client's only job is to render each block that has text.